Claude Design now produces the content for League's weekly town hall and company conference, with League's own design system and branding built in, so staff no longer spend hours polishing decks. Signy Roland, AVP of AI Transformation at the healthcare software company, offered this to Anthropic as one example of how roles at League are blurring. She also said that the compliance, legal and finance teams are now coding, along with the COO.